**Annotated file: the sample project-level CLAUDE.md**

Anthropic's guide "Scaling agentic coding across your organization" gives this example of a project-level CLAUDE.md, a Markdown file of facts and rules for one project. The project is a sample, so its tools and values are illustrations.

```markdown
# Project Feline - Cloud Task Scheduler

## Development Environment
- Use Node.js 18+ with nvm for version management
- Run `npm run setup` for initial environment configuration
- All database changes require migration files in `/migrations`

## Claude Code Guidelines
- Always run tests before committing: `npm test`
- Use TypeScript for all new modules
- Follow our API naming convention: `/api/v2/tasks/{resource}`
- Security: Never commit API keys or database credentials in code

## Architecture Notes
- Task scheduling uses Redis queues for job management
- All external API calls must include retry logic and timeouts
- Database queries should use connection pooling for performance

## Current Sprint Focus
- Implementing distributed task execution
- Focus on fault-tolerance and recovery patterns
- All scheduling logic requires unit tests + integration tests
```

Below the title come four second-level headings, each holding three bullets.

**Development Environment** covers getting the project running. It names the runtime and its version manager, gives the one-time setup command, and says where migration files must go whenever the database changes.

**Claude Code Guidelines** sets working rules for Claude Code: test before each commit, write new modules in the chosen language, match the API path pattern, and keep API keys and database credentials out of committed code.

**Architecture Notes** mixes a design fact with constraints. The fact is the queue technology behind job management. The constraints are retries and timeouts on every external API call, and pooled connections for database queries for the sake of performance.

**Current Sprint Focus** describes present work. It states what is being built, ranks fault-tolerance and recovery patterns as priorities, and demands both unit and integration tests for all scheduling logic.